The `anthropic-beta` header is sent by the Claude Office add-in when the manifest parameter `azure_base_url` routes its Foundry direct connection through an organization's gateway. With keyless sign-in, where users authenticate with Microsoft Entra ID tokens, the add-in sends the `authorization` header as well. The gateway's CORS preflight, the OPTIONS response in which `Access-Control-Allow-Headers` lists permitted request headers, must allow both. Allowing the header is only half of the job for `anthropic-beta`: the gateway must also forward it to Microsoft Foundry.